Model choice never decides whether Claude can receive a picture, since all Claude models accept images. Choosing between a Messages API request and a Claude Managed Agents session involves no switch either, because image support is always on in both. What does vary is the platform: three of them, namely Claude Models on Google Cloud (Google managed), Amazon Bedrock, and Amazon Bedrock (bedrock-runtime), take only base64-encoded images. The feature behind all of this is called vision.